`design_project_member_role_updated` (`DesignProjectMemberRoleUpdated`) records a change to a member's role on a Claude Design project. The Claude Compliance API returns it from `GET /v1/compliance/activities`. The `role` field holds the role after the change, one of "viewer", "commenter", or "editor". The role held before the change is in `previous_role`, which is optional and may be null.